Which storage and processing geography applies when a team runs Claude Managed Agents through AWS? On Claude Platform on AWS the answer is `"us"`, and nothing has to be selected to get it. The data residency setting that covers at-rest storage and endpoint processing is workspace geo, and this platform offers no way to configure it. Sessions simply run with `"us"` as their effective value, matching the one workspace geo that currently exists.